**Thinking blocks from Claude Fable 5.1 and Claude Mythos 5.1 on replay**

A thinking block produced by Claude Fable 5.1 or Claude Mythos 5.1 was, as of September 1, 2026, preserved across turns only for the model that produced it or a newer one. When such a block was replayed to an earlier model, the API dropped it. Sending the `thinking-binding-controls-2026-08-01` beta header makes dropped blocks visible in the `input_transformations` response field.